**Pull request description: add refusal fallbacks to the screenshot captioner (Java, Claude Fable 5.2)**

**Why.** Our captioner sends screenshots to `claude-fable-5-2` through the Claude Java SDK. It never opted in to refusal fallbacks, so any refused request simply stopped. New code for Claude Fable 5.2 should include the server-side `fallbacks` parameter by default, and this change brings us in line.

**What changed**

1. The call moves to `client.beta().messages()`, with `MessageCreateParams` imported from `com.anthropic.models.beta.messages`. The `fallbacks` parameter travels on the beta messages call and needs the header `server-side-fallback-2026-07-01`.
2. The builder gains two lines:

```java
.fallbacksDefault()
.addBeta(AnthropicBeta.SERVER_SIDE_FALLBACK_2026_07_01)
```

3. The image is now a `BetaContentBlockParam`, created in the shape `BetaContentBlockParam.ofImage(BetaImageBlockParam.builder()...build())`.
4. API failures are logged with their classification:

```java
} catch (AnthropicServiceException e) {
    e.errorType().ifPresent(type -> System.out.println("Error type: " + type));
}
```

**Notes for reviewers**

The method that adds the image is still `.addUserMessageOfContentBlockParams(...)`. This is not a missed rename. The beta builder's method has no "Beta" in its name, even though the items it takes are beta types, and `addUserMessageOfBetaContentBlockParams` is not the call.

`errorType()` returns `Optional<ErrorType>`, not a bare value, hence the `ifPresent`. The log line now separates `RATE_LIMIT_ERROR` from `OVERLOADED_ERROR` and other types.

**Alternative considered**

We could name the fallback model ourselves with `.fallbacksOfFallbackParams(List.of(BetaFallbackParam.builder().model(Model.CLAUDE_OPUS_4_8).build()))`. Nobody on the team had a preference, so this change uses `.fallbacksDefault()`.